# Code review: a dream job on Claude Platform on AWS

The change under review creates a dream, the Dreams API's asynchronous job that reorganizes a memory store from past sessions, and then handles the result. The API is in beta and research preview.

```bash
curl https://aws-external-anthropic.$AWS_REGION.api.aws/v1/dreams \
    -H 'Content-Type: application/json' \
    -H 'anthropic-version: 2026-10-21' \
    -H 'anthropic-beta: dreaming-2026-04-21' \
    --aws-sigv4 "aws:amz:$AWS_REGION:aws-external-anthropic" \
    --user "$AWS_ACCESS_KEY_ID:$AWS_SECRET_ACCESS_KEY" \
    -H "x-amz-security-token: $AWS_SESSION_TOKEN" \
    -H "anthropic-workspace-id: $ANTHROPIC_AWS_WORKSPACE_ID" \
    -d @dream.json
```

**Request: approved.** The regional `aws-external-anthropic` host and the SigV4 signing string are right for Claude Platform on AWS. The access key pair goes in `--user`, the session token and workspace ID have their own headers, and the version and beta headers are present.

```python
# Python; `dream` is the parsed JSON of a polled dream
if dream["outputs"]:
    result_store = dream["outputs"][0]["memory_store_id"]
```

**Result handling: changes requested.** A non-empty `outputs` doesn't prove success. Only `completed` means that the dream finished and the output store holds the full result. A `failed` dream stopped on an error, described in `error`, and a store it references keeps what was written beforehand. A `canceled` dream was halted by a cancel request before completing or failing, and its referenced store also keeps what was written. The submitted check would accept both partial stores. Suggested version:

```python
if dream["status"] == "completed":
    result_store = dream["outputs"][0]["memory_store_id"]
elif dream["status"] == "failed":
    print(dream["error"]["type"], dream["error"]["message"])
elif dream["status"] == "canceled":
    print("canceled; output may be partial or absent")
```

One follow-up: if this branch later logs `usage`, don't treat the counts of a canceled dream as settled, because they can keep changing after the cancel.